Someone selling handmade candles has just signed up for Shopify and doesn't know what to set up first, how to improve product pages, or what the store's data says about growing sales. Sidekick, Shopify's AI assistant, is built for questions like these, and Claude powers it. As Anthropic's retail guide describes it, Sidekick provides conversational commerce guidance to merchants, so the seller asks in ordinary language. The assistant does three things that match this seller's needs: it guides new merchants through setup, helps optimize listings, and surfaces growth opportunities from business data. The guide frames the aim as making expert guidance, previously available only to enterprises with dedicated teams, available to merchants regardless of their experience.